**How to plan a multi-turn RAG support assistant with Claude**

Retrieval augmented generation (RAG) lets Claude draw on internal knowledge bases or customer support documents. The steps below apply points from the evaluation in the Claude Cookbook guide "Retrieval augmented generation", published July 2, 2024, to an assistant that chats over several turns.

1. **Keep the transcript in your application.** The Anthropic Messages API is stateless, so nothing from one request carries into the next on its own. Store each user message and each assistant reply as the conversation proceeds.

2. **Resend the whole conversation every time.** When a customer asks a follow-up such as "and how do I undo that?", the request must include all earlier user and assistant messages as well as the new question.

3. **Consider the context window when planning retrieval.** A model with a larger context window can take in more of the retrieved information. Having more of that information available raises the quality of the answer it generates.

4. **Test the prompt with the Evaluation tool.** Run test cases and look for edge cases, the inputs on which the prompt might not work well. Rate the individual results, then read across all of the test cases to see whether performance stays consistent.

5. **Refine the prompt.** Revise it where the ratings were weak and evaluate again. Improving prompts in this way is what the Evaluation tool is for, with a more robust application as the goal.